**What quality guidelines and process steps each control**

Quality guidelines, a list of attributes written into a prompt for Claude, govern what the output looks like. Process steps, a set of instructions for the model to work through, govern how Claude arrives at that output. Claude Academy's Claude with Amazon Bedrock course draws this distinction. For a short story, "keep under 1,000 words" is a quality guideline, whereas "Pick the most interesting talent" is a process step.